A systems administrator runs a cleanup job that sweeps the scratch area of a shared build server every few minutes. One developer on that server removes a stray folder, restarts, works briefly, and then has shell commands refused again. Restarting has become his hourly workaround.

In Claude Code, a `task output swap refused` error that repeats means a process is replacing, linking, or removing entries under Claude Code's temp directory while the session runs. Claude Code keeps each Bash command's output in a file there and refuses to use a path that no longer leads to the file it created.

The fix is to move those files away from the interfering process: set `CLAUDE_CODE_TMPDIR` to a directory that nothing else manages, then restart Claude Code. The administrator should also confirm v2.1.260 or later, since earlier versions sometimes showed the message with no link or moved directory present.